**Q: I can't find any button for managing the conversation I'm looking at in the Claude app. Are the controls for removing a chat and changing its title in two different places?**

Both controls sit in one spot, and it is easy to overlook because it looks like a label. The conversation's name at the top of the screen is clickable. Clicking it brings up options for that conversation, including both "Delete" and "Rename".

So the first steps are identical whichever action you want: navigate to the conversation, then click its name at the top. Only the last step differs. Choose "Delete" to remove the conversation, or choose "Rename" to give it a different name.